**Scheduled tasks in Claude Code on the web with a disabled model**

Scheduled tasks in Claude Code on the web changed how they pick a model when the organization has turned off the one they use. In the Claude Code 2.1.352 release (December 17, 2026), a Sonnet task, for example, began usually running on the newest allowed Sonnet instead of switching to Opus.